Documentation and knowledge preservation is part of the code modernization and legacy system migration use case in Anthropic's financial services guide to building autonomous AI agents. Claude analyzes existing documentation, code comments and runbooks and synthesizes the information into knowledge bases. Interactive sessions with experts generate technical documentation, architectural diagrams and training materials. The guide says this captures decades of embedded expertise.